The rate at which agent tasks turned into completed pull requests doubled under an approach where an agent checks its own fixes before any person looks at them, as reported in July 2026 by Jason Clinton, Anthropic's Deputy CISO. The agent works autonomously on CI/CD maintenance issues, meaning problems in continuous integration and deployment. CircleCI built it on Claude and named it Chunk.